Sign Out User is an endpoint of the Claude platform's beta organization Users API. It signs a member out of Claude everywhere, and it does so without removing them from the organization. The call is a `POST` to the member's path with `/sign_out` appended, and `user_id` names the member.

```
POST /v1/organizations/users/{user_id}/sign_out
```